**Getting Claude's help to move a project to Claude Sonnet 5.6**

*I've got an app on an older Claude model and I'm nervous about upgrading. Can Claude help, ideally showing me the damage before touching anything?*

Yes. The `/claude-api` command takes a plain-language request. To see what would break with no edits, use:

```text
/claude-api list what breaks moving to claude-sonnet-5-6. Don’t edit code.
```

When you're ready, ask for the migration:

```text
/claude-api migrate this project to claude-sonnet-5-6
```

The same command can revise your prompts for Claude Sonnet 5.6, limited to behavior you confirm:

```text
/claude-api update this project’s prompts for claude-sonnet-5-6. Only fix behavior that I confirm.
```

It can also start a new project:

```text
/claude-api build a small app that uses claude-sonnet-5-6
```